`sandbox.ripgrep` and `sandbox.socatPath` tell the Claude Code sandbox, which isolates Bash commands, to use particular binaries. `sandbox.ripgrep` uses your own ripgrep binary inside the sandbox and can go in user settings (`~/.claude/settings.json`) or managed settings. `sandbox.socatPath` points the sandbox proxy at a `socat` binary outside `PATH`, and it can go only in managed settings, which your organization deploys.